A token's header doesn't get to choose its own algorithm when an app verifies Sign in with Claude (beta) ID tokens by hand. The app compares `alg` with a known expected value and rejects anything different, allowing both ES256 and RS256 only during a switch between algorithms. That expected value is the **ID token signing algorithm** on the app's **Settings** tab in the Claude Console.